Claude Managed Agents is Anthropic's pre-built, configurable agent harness that runs in managed infrastructure, and it is currently in beta. It gives Claude built-in tools in four categories. Bash runs shell commands in the sandbox. File operations handle reading, writing, editing and searching files there. Web search and fetch look things up online and retrieve content from URLs. MCP servers link the agent to external tool providers.